A senior reviewer at an asset management firm signs off on the work of junior colleagues. Her recurring problem is a figure in a memo that nobody can place: someone remembers seeing it in a filing, but finding the exact spot takes half an hour of scrolling.

The Kepler plugin for Claude addresses that checking step. Its Claude marketplace listing says that Kepler returns verified figures "with every number traced back to its source document, page, and line item." The trace has three levels: which document, which page of it, and which line on that page. The underlying material is SEC filings, earnings transcripts and market data. The description of the figures as verified is the listing's own claim. To check a number in a memo, the reviewer follows its citation to the named line item.